**Q: I believe Zoom Cobrowse can run without HTTPS on my own machine but needs it once deployed. Is that right, and what else in the browser can trip me up?**

That's right: HTTPS is required, with an exception for loopback/local development. The Zoom plugin's Cobrowse preflight runbook, in the anthropics/knowledge-work-plugins GitHub repository, lists two more browser and security constraints. Your CSP (Content Security Policy) and CORS (cross-origin resource sharing) settings must allow Zoom domains. Third-party cookie and privacy settings can also affect reconnect behavior. These constraints show up in the runbook's decision tree too, where an integration that works locally but fails in production calls for checking HTTPS, CSP/CORS and reverse proxy pathing.